At a regional hospital supplier on a Claude Enterprise plan, the operations lead, Tomasz, sent an all-staff memo asking people to stop clicking the thumbs up and thumbs down icons on Claude's replies. New hires never saw the memo, and he is tired of resending it.

A memo depends on each person remembering it, while Claude has a setting made for this. On Team and Enterprise plans, the "Rate chats" setting is changed for the organization, and it governs the ability of the organization's members to submit thumbs up / thumbs down feedback to Anthropic. A Primary Owner or Owner changes it with a toggle. Tomasz can switch the toggle himself if he holds one of those roles, or he can ask a colleague who does.